**Did Claude Tag get some update about using my own accounts in Slack channels?**

Yes. On September 24, 2026, Anthropic announced that Claude Tag supports personal connectors in channels. Claude Tag is the beta product that adds Claude to a Slack channel, and a personal connector is a tool you have connected to your own Claude account. When you make a request in a channel, Claude can use your connectors to fulfil it. Two limits come with the feature. Nobody else in the channel can use your connectors, and you control how the output is presented.